Months after a freelancer built a menu-translation tool for a restaurant group, a new maintainer wants translations from Claude to appear progressively. She writes the streaming call with arguments like `model:` and `maxTokens:`, and PHP throws `Unknown named parameter $model`. The project is still on an old SDK release, and she isn't sure which package to update.

Anthropic's PHP SDK is distributed through Composer as `anthropic-ai/sdk`. One command brings the install forward:

```
composer require "anthropic-ai/sdk"
```

The target is v0.5.0 or later, where streaming calls such as `$client->messages->createStream(...)` accept named parameters. Versions up to and including v0.4.0 used a single `$params` array instead, which is the reason her call was rejected.